Priya leads a small team of user researchers. She spends much of her day in an AI assistant, and she is tired of switching windows every time she needs to plan a study, line up participants or pull findings together.

Rally's MCP server addresses this. It is listed as a plugin in the Claude marketplace under the name rally-mcp, and it connects Rally to an agentic recruitment workflow. The listing says it is designed for research teams who want to accelerate synthesis, recruiting and study planning without leaving their AI environment, which matches the three jobs Priya wants in one place. Through the server, she can search her participant pool in natural language, manage studies and interview sessions, and draft new studies through conversation.